`/review` in Claude Code became an alias of `/code-review` in version 2.1.223. The `/code-review` command reviews the current diff or a PR, and `/code-review ultra` runs a deep cloud review. The same release changed what happens when no effort level is given: the command reuses the level typed last, and typing a new level changes it.

```
/code-review <level> <pr#>
/code-review high
/code-review ultra
```